Before inviting real subscribers to a pricing interview, Oluwaseun, an analyst at an audiobook service, wants to run some trial rounds with simulated respondents instead of people. He assumes these rehearsals are free and plans to run many of them.

That assumption doesn't hold in Perspective AI, the service that runs customer research as AI-moderated conversations and offers a connector for Claude. Its Claude marketplace listing states: "Tests with AI participants use workspace credits." The line appears alongside the listing's description of what Claude can change. Since Claude works inside the Perspective AI workspaces that the signed-in user already has access to, Oluwaseun should count each test with AI participants as something that draws on workspace credits, and decide how many he wants before starting them.